**Writing a cleanup script that deletes projects through the Compliance API. When it hits a 503 with `deletion_not_run`, how does it decide whether to loop again?**

Read the `x-should-retry` response header, because the error code alone doesn't settle it. This applies to the project delete and the file delete in the new projects experience.

- `true`: send the delete again with exponential backoff (start at 1 second, double up to 60 seconds). The condition can last a while, so the first retry or two may also fail.
- `false`: stop. Every further attempt returns the same response.

In both cases, the failed request itself deleted nothing. If you stop and the content still has to go, check whether an earlier call already removed the project, then contact your Anthropic representative with the `request-id` header.